To see which tools Claude ran while a chat continued in a cloud session, a Claude Enterprise reviewer reads the `content` of each message that the Compliance API returns. The unified Claude experience chat is not split, so its cloud work sits inside the one chat, subject to documented exceptions that chat messages leave out. A tool's `name` and `input` are in `tool_use` blocks. Its output, which may include connector text kept in a file, is in `tool_result` blocks, and `tool_use_id` links each result to its call.